Users of a data-migration agent might care only about which tables are finished, while the agent's interim messages cover other ground. If the agent runs on Claude Sonnet 5, the remedy is to write into the prompt exactly what these messages should contain and how long they should be, then include samples. That combination of explicit description and examples is how Claude Sonnet 5's user-facing progress updates get matched to a use case.